**Suppose Claude's API sends back a field with an unexpected type. At what point does my C# code find out?**

By default, only when it reads that field. The Anthropic C# SDK raises nothing on receiving a response that doesn't match the expected type, which happens rarely. It throws `AnthropicInvalidDataException` if you directly access the mismatched property, and that line may sit far from the original request.

To move the check forward, call `Validate` on the returned message:

```csharp
var message = await client.Messages.Create(parameters);
message.Validate();
```

`client` is an `AnthropicClient` and `parameters` is a `MessageCreateParams`. The `Validate` call checks upfront that the response is completely well-typed. The `ResponseValidation` option is the configuration-based alternative, available on the client or through `WithOptions`.